Per-message `output_config` is supported by Claude Sonnet 5.5 on supported platforms, where it switches the effort level partway through a conversation and preserves the prompt cache. Effort controls how many tokens the model spends, and the new level is set with a `system` message in `messages`. The feature requires adaptive thinking, the model's default. Under `thinking: {"type": "between_tools"}`, effort cannot change mid-conversation, and a per-message `output_config.effort` at a different level returns a 400 error.